**How do I reach the people who run the MCP Registry?**

*I'd love to follow along with the MCP Registry work. Who's in charge these days? I remember Tadas co-leading. And where do they talk?*

Radoslav Dimitrov of Stacklok (@rdimitrov on GitHub) leads the Model Context Protocol (MCP) Registry Working Group. Your memory reflects the earlier arrangement: on 2026-07-30, Tadas Antanavicius (@tadasant) stepped down as Lead and Dimitrov became sole Lead, with Antanavicius remaining a WG Member. The group holds a working session every week. It lasts 30 minutes and is used for technical discussion, triage, and proposal review. On Discord, the group's channel is `#registry-dev`, and the registry service's code is in the modelcontextprotocol/registry repository.